One license can land at either end of the risk scale. LGPL code linked dynamically earns a Low rating, whereas LGPL code linked statically into a proprietary product earns Critical. A review that stops at "LGPL — weak copyleft, linking rules vary" and skips the question of how the library is linked is described as the answer that gets an engineer sued. The warning, and the rule that severity follows the linking analysis, appear in the `oss-review` skill of the ip-legal plugin in Anthropic's claude-for-legal repository.